Code execution and file creation lets Claude change a document from one format to another while preserving or enhancing the content. A Word document can become a presentation, and an Excel spreadsheet can become a Word report, as with this prompt:

```
Explain this Excel spreadsheet in a Word report with commentary.
```

Claude also supports workflows with several conversions, such as taking an uploaded CSV and producing a financial model, a memo summarizing it and a PowerPoint of the results. Every Claude plan includes the feature.